**Surely a worker key that we revoked stays revoked after restoring a database backup of self-hosted Claude Managed Agents?**

It doesn't if you revoked it after the backup. Environment keys, which workers authenticate with, return to their backup state along with the other records. That has two effects:

- Keys revoked after the backup work again, so you have to revoke each of them again.
- Keys created after the backup are gone, so any of your own workers whose key is missing need a new one.

The `cma-server-admin` tool covers both cases from the old release's archive. Use `list-keys` to see each environment's keys, `revoke-key` to revoke one, and `mint-key` to create one. Make these corrections while the server is running without its sandboxes.